**Q: I changed my live Sign in with Claude app's homepage from `example.com` to `www.example.com`, and now customers can't sign in. I reverted it and they still can't. Why?**

Adding `www.` counts as changing the homepage's hostname, and so does switching to any other subdomain. On a live OAuth app for Sign in with Claude, which is a beta service, adding, removing, or altering that hostname cuts sign-in down to the app's test users.

Reverting doesn't help, because restoring the old hostname leaves the restriction in place. It lasts until Anthropic approves the change. In the meantime, only people on the **Test users** list in the Claude Console can sign in.